# How to move an MCP SDK up to Tier 1

Maintainers of a Model Context Protocol (MCP) SDK request a higher tier in four steps. This walkthrough targets Tier 1 (Fully Supported).

**1. Self-assess against the Tier 1 requirements.**

Performance commitments:
- Conformance tests pass at 100%.
- New protocol features land before the new spec version's release; the timeline is agreed per release and depends on how complex the features are.
- Issues are triaged within 2 business days.
- Critical (`P0`) bugs are resolved within 7 days.

Things you must publish:
- A stable release, meaning a version explicitly marked as production-ready. Version `1.0.0` or higher without a pre-release identifier such as `-alpha`, `-beta` or `-rc` is the typical example.
- Clear versioning, which means patterns idiomatic for your ecosystem plus a documented breaking-change policy.
- Comprehensive documentation with examples for all features.
- A dependency update policy.
- A roadmap: concrete steps and work items that track implementation of the required specification components.

**2. File the request.** Open an issue in the `modelcontextprotocol/modelcontextprotocol` GitHub repository and attach the supporting evidence.

**3. Meet the conformance threshold on the latest stable release.** For Tier 1 that is 100%. A perfect result on unreleased code or on a pre-release build does not satisfy this step, because the check applies to the latest stable release.

**4. Get approval from the SDK Working Group.** The group makes the final tier assignment and records both the decision and its rationale, as its charter sets out.